**Three sampling settings to review in C# code that uses the chat adapter**

During an upgrade to version 13.0.0 of the `Anthropic` C# package, for Claude API version `2026-10-21`, look for places that tune sampling on a chat client. Values for temperature, top-k, and top-p are ignored when the client is an `IChatClient` adapter created with `AsIChatClient()`. The properties involved are `ChatOptions.Temperature`, `ChatOptions.TopK`, and `ChatOptions.TopP`.